**Reps per prompt**

Reps per prompt is the number of times each eval prompt is run when scoring a Claude-powered app. Model outputs vary from run to run, and repetition tightens the score estimate. Extra reps are especially worthwhile on a small eval set or when the budget has room. The count is an explicit choice for the person running the hill-climb and should not be defaulted silently. With more than one rep, a case's result is recorded as "k of N reps passed" instead of a single pass/fail.